**A partner team wants to reuse our saved Claude transcripts, thinking blocks included, with their own account and system prompt. Signatures are cross-platform, so that's fine, right?**

Cross-platform support is real, but your plan touches both limits on reuse.

The first concerns accounts. Thinking blocks from some Claude models work only in the account that produced them or in a linked account, so an unlinked partner account can't use blocks from those models.

The second concerns context. On models with preserved thinking, a block is tied to the system prompt, the tools and the messages that came before it. Swapping in the partner's system prompt changes what the block is bound to. Check which model produced the transcripts before counting on the reasoning carrying over.